**`not_found_error` and its neighbors**

`not_found_error` accompanies HTTP 404 in Claude Managed Agents (beta) and means that the requested resource doesn't exist. Two other request-side errors describe different problems. `invalid_request_error`, with HTTP 400, covers a malformed request or one missing required parameters. `request_too_large`, with HTTP 413, covers a body above the maximum allowed size. A 404 therefore directs attention to which resource was asked for, not to the shape or size of the body.